# Change request: add Transcript and Safety Case delivery to a workspace

**Product:** Enterprise Frontier Safeguards (EFS, beta) on Claude Platform, with customer-owned storage in Amazon S3.

**Requested change.** The workspace already keeps its Sealed Safety Data in a bucket in our AWS account. We want its Transcripts and Safety Cases delivered to that bucket too.

**Scope.** The requester asked for Safety Cases only, which EFS doesn't offer. Transcripts and Safety Cases travel together to one bucket, so this change brings both. The work has two steps: confirm that the bucket can receive them, then select it for the workspace.

**Pre-check.** Read the names of the bucket's IAM roles.

- If they start with `anthropic-efs-<RoleDigest>-`, the bucket qualifies and the change proceeds.
- If they are fixed, such as `anthropic-efs-ingest`, the bucket can't receive Transcripts and Safety Cases. The change then becomes a move to a new bucket, selected under both storage settings.

**Implementation.** In the Claude Console, open the workspace's Data retention page (platform.claude.com/data-controls/retention). Select one and the same bucket under **Safety Case and Transcript storage** and under **Sealed Safety Data storage**, then save.

**Risks.**

| Risk | Effect | Response |
| --- | --- | --- |
| A different bucket is picked for Transcripts and Safety Cases | The save can succeed while that bucket might not receive them | Compare both settings before saving |
| Anthropic refuses the bucket in its check at save time | The whole save stops | Fix the bucket's setup and save again |
| **Safety Case and Transcript storage** doesn't appear with the **Enterprise Frontier Safeguards** card selected | The change can't be made on the page | Contact the Anthropic account team |